**Q: Raw 720p .yuv from the Zoom Video SDK to MP4. Command?**

For a raw 720p YUV420 file captured from the Zoom Video SDK, the Windows raw capture example in the partner-built Zoom plugin of anthropics/knowledge-work-plugins uses FFmpeg like this:

```cmd
ffmpeg -video_size 1280x720 -pixel_format yuv420p -framerate 30 -f rawvideo -i video.yuv -c:v libx264 output.mp4
```

The options before `-i video.yuv` describe the input, which is necessary because a raw YUV file has no header: 1280×720 frames, the `yuv420p` planar format, an assumed rate of 30 frames per second, and raw video with no container. The output side uses `-c:v libx264` and writes the result to `output.mp4`.